**Q: What belongs in the 401 and 403 challenges my MCP server sends? I was going to report one missing scope at a time and add `offline_access` so clients can refresh.**

Change both plans. Where your SDK allows it, a protected Model Context Protocol (MCP) server should include `resource_metadata` and `scope` in its `401` and `403` challenges. List every scope that the operation needs at once, not one per response.

Leave `offline_access` out of the challenges, and also out of `scopes_supported` in the server's Protected Resource Metadata document. The reason is that your MCP server doesn't need refresh tokens; its role in the OAuth flow is to validate access tokens.